# Code review: reporting a failed async tool call in the Messages API

The application under review uses async tools with the Claude Messages API, which let a custom tool's call receive more than one result. It builds this `tool_result` block, shown as JSON, when a job crashes:

```json
{
  "type": "tool_result",
  "tool_use_id": "<id of the call>",
  "status": "error",
  "is_error": true,
  "content": []
}
```

**Comment 1: the `status` value.** Only `"running"`, `"completed"` and `"failed"` are accepted. The value `"error"` draws the 400 error `Input should be 'running', 'completed' or 'failed'`. Use `"failed"`.

**Comment 2: two fields in conflict.** A block with both fields is rejected with `` `status` and `is_error` cannot be sent together ``. Changing the flag to `is_error: false` doesn't help, since that still counts. Delete `is_error` and keep `status`. If an SDK helper adds `is_error` on its own, stop using the helper here and construct the block yourself.

**Comment 3: nothing in `content`.** A result marked `status: "failed"` or `is_error: true` has to say what failed. Empty or absent `content` produces ``content cannot be empty if `is_error` is true``.

**Comment 4: the proposed screenshot.** The author suggested filling `content` with an image of the crash. That would fail with ``all content must be type `text` if `is_error` is true``, because a failed result may contain text only.

The revised block:

```json
{
  "type": "tool_result",
  "tool_use_id": "<id of the call>",
  "status": "failed",
  "content": [
    {"type": "text", "text": "The export job crashed while writing the output file."}
  ]
}
```